Per-token speed does not say when a job on the Claude API will be finished, because a faster model isn't automatically a faster task. A useful comparison table gives each candidate Claude model a row, filled in from runs on the same eval. One column holds output tokens per task. The column that the choice rests on is seconds per completed task.